# Running the tool loop on a server-held conversation in Go

An application that keeps its conversation on the server with a message thread (beta) in the Anthropic Go SDK can also run the tool loop over that same conversation. It passes its tools to a method on the thread itself, and the runner it creates shares the thread's `MCPServers` slice. That method is `NewToolRunner`:

```go
thread.NewToolRunner(tools)
```